**The MCP toolset must go in the same update as its server**

An MCP toolset has to be removed together with its MCP (Model Context Protocol) server when you take that server away from a session in self-hosted Claude Managed Agents 0.20.0. Both removals belong in one update. If the update doesn't include both, it returns a `400` error and the agent retains its access to the server, so treat that error as a sign that nothing was revoked.